**Q: If I lock the egress allowlist down to two internal domains, will sign-in and our MCP servers break?**

They won't break because of the list. In Claude Desktop on third-party (3P), the app's own connections for inference, sign-in, model discovery, telemetry export, and MCP servers aren't checked against `allowedEgressHosts`, so they need no entry. The list also doesn't limit the update checks that the sandbox virtual machine makes for itself.

Two caveats apply. A shell command or a Claude Code HTTP hook that calls your gateway, inference provider, OTLP collector, or `api.anthropic.com` does need that host in the list. Your perimeter firewall is also a separate, outer layer from this key, so a host stays unreachable if your corporate network blocks it.